**Q: Claude's AI policy draft looks thorough, but it barely touches our volunteers. Did I prompt it wrong?**

Not necessarily. An AI policy generated by Claude is a comprehensive foundation, and it is meant to be revised, since you are the one who knows your organization's unique risks. Read the draft, note where it is thin, and ask Claude to strengthen those particular sections. For your case, try "Add more detail about volunteer use of AI tools." Claude Academy offers two other sample requests of the same kind: "Expand the section on handling images of minors" and "Include specific language about our advocacy work and AI-generated content." Use the ones that match what your nonprofit does, or write your own for other concerns.